**Design note: keeping a shared API on v1.0 tokens while adding a Claude connector**

**Context.** Our API has one Microsoft Entra app registration that issues v1.0 access tokens to several apps. We want to offer an MCP server as a connector in Claude, which requires registering the server's URL as an Application ID URI. The server sits on a vendor's hostname that our tenant hasn't verified, and Entra by default refuses such a URL on a v1.0 registration.

**Rejected: moving the shared registration to v2.0.** Setting `requestedAccessTokenVersion` to `2` alters tokens for all callers. Among the differences, `iss` changes and ends in `/v2.0`, `aud` becomes the API app's Application (client) ID, and `upn` is absent by default. One of our services reads `upn`. Reversal is also restricted: as long as the URL is registered, going back to v1.0 takes a tenant administrator's exemption from Microsoft's identifier URI restrictions.

**Rejected: `use_guid`.** Adding the `aud` optional claim with the `use_guid` property, before the URL is added, would keep us on v1.0. It also puts the API app's Application (client) ID in `aud` for every access token, and we would first have to confirm that each validating service accepts that ID. One of ours doesn't.

**Deferred: custom domain.** Serving the MCP server from a custom domain verified in our tenant, and registering that URL, also preserves v1.0. The vendor controls the hostname today.

**Chosen: a separate app registration.** This option depends on the MCP server accepting v2.0 tokens, and ours does. We create a registration for the MCP server alone, expose a scope on it, set the token version and register the URL there, and have clients request that scope. Our OAuth client is a separate registration, so it needs an admin-consented API permission for the newly exposed scope.